Parallel workflows, which run multiple agents simultaneously, are not suited to every task, and Anthropic's "Building Effective AI Agents" guide lists cases to avoid. It advises against them when agents need to build on each other's work or require cumulative context in a specific sequence. It also advises against them when the task demands a specific order of operations or deterministic results from a defined sequence, and when resource constraints such as model quotas make parallel processing inefficient.